**The error comes from company policy, not from a typo**

Hana is setting up a claims-triage tool at an insurer and runs the Google Cloud command that Anthropic's Verification Portal gave her for linking the project. It fails with "do not belong to a permitted customer". She rereads the command for mistakes and finds none.

This error, which can also read "not in permitted organization", points to a domain-restricted sharing policy. Such a policy allows IAM grants only to members of the company's own Google Cloud organization, so the grant to Anthropic is refused.

Hana should ask the Google Cloud organization admins to let this project grant a role to Anthropic's verifier service account. The command names that account, so she can pass it along from there. Once the admins have made the change, which can take up to 15 minutes to apply, she runs the command again.